**Confirming that Claude is live in a Slack channel**

After Claude has been added to a Slack channel, two things are worth knowing: whether Claude Tag is running there and what Claude is able to reach. One question answers both. The fact that Claude responds shows it is working, and its answer describes the access available in that channel. The question to send is:

```text
@Claude what can you access from this channel?
```